Settings for a fishing-charter booking service arrive from a configuration store at startup, and the developer has been writing them into the process environment just so the Claude client will see them.

That detour isn't needed. A Claude Platform on AWS SDK client accepts the AWS region and the API key when it is created, as an alternative to `AWS_REGION` and `ANTHROPIC_AWS_API_KEY`. In Python, where `key` holds the API key, the arguments are `aws_region` and `api_key`:

```python
from anthropic import AnthropicAWS

client = AnthropicAWS(api_key=key, aws_region="us-west-2")
```

The other SDK languages use these names:

| Language | Region | API key |
| --- | --- | --- |
| TypeScript, PHP | `awsRegion` | `apiKey` |
| Go | `AWSRegion` | `APIKey` |
| Java | `.region()` | `.apiKey()` |
| C# | `AwsClientOptions.AwsRegion` | `AwsClientOptions.ApiKey` |
| Rust | `.region()` | `Auth::ApiKey` |